**Q: I tried passing `"/workspace/repo"` as the identifier to `Sessions.Resources.Update`, since that path is unique in my session. Wrong idea?**

Yes. In the Go SDK for Claude Managed Agents (beta namespace), `client.Beta.Sessions.Resources.Update` finds a mounted GitHub repository by resource ID. Neither the mount path nor the repository URL serves as the identifier. List the session's resources to get the ID, then use it:

```go
listed, err := client.Beta.Sessions.Resources.List(ctx, session.ID, anthropic.BetaSessionResourceListParams{})
if err != nil {
    panic(err)
}
repoResourceID := listed.Data[0].ID

_, err = client.Beta.Sessions.Resources.Update(ctx, repoResourceID, anthropic.BetaSessionResourceUpdateParams{
    SessionID:          session.ID,
    AuthorizationToken: "ghp_your_new_github_token",
})
```

`listed.Data[0]` is simply the first resource returned, so a session with several resources needs you to pick the entry you mean to update.